**Q: My logs show `web_search_requests` on some responses and `web_fetch_requests` on others. Do both of these counters turn into fees?**

Only the first one does. Both live in `usage.server_tool_use`, the part of a Claude API response that counts server-side tool calls. A response after one web fetch includes:

```json
"server_tool_use": {
  "web_fetch_requests": 1
}
```

After one web search it includes:

```json
"server_tool_use": {
  "web_search_requests": 1
}
```

Web search is charged on top of token usage, at $10 USD per 1,000 searches on the Claude API, so `web_search_requests` feeds a fee. Web fetch has no charge beyond standard token costs, which makes `web_fetch_requests` a usage count with no fee attached. For fetches, the cost shows up in the token fields of `usage`.